# A conversation about keeping a SPIRE token fresh on bare metal

*An engineer is wiring a long-running service on a physical server to the Claude API using Workload Identity Federation and SPIRE.*

**Engineer:** I fetched a JWT-SVID, the signed identity token, from the SPIRE Agent and saved it. A few minutes later it had expired.

**Colleague:** That matches SPIRE's built-in default lifetime of 5 minutes. At that length, something has to replace the token continuously.

**Engineer:** Do I write the refresh loop myself?

**Colleague:** spiffe-helper already does it. It connects to the agent's socket, requests a JWT-SVID for the audience you name, stores it in a file, and fetches another ahead of expiry. This is the `helper.conf`:

```text
agent_address = "/run/spire/sockets/agent.sock"
# The JWT-SVID file is written under cert_dir
cert_dir      = "/var/run/secrets/anthropic.com"
daemon_mode   = true

jwt_svids = [{
    jwt_audience       = "https://api.anthropic.com"
    jwt_svid_file_name = "token"
}]
```

**Engineer:** Is the `daemon_mode` line mandatory?

**Colleague:** Daemon mode is the default. The line just says so explicitly.

**Engineer:** `jwt_svid_file_name` has no directory in it. Where does the file go?

**Colleague:** Under `cert_dir`, so here the full path is `/var/run/secrets/anthropic.com/token`.

**Engineer:** And the audience?

**Colleague:** For the Claude API it is always `https://api.anthropic.com`.

**Engineer:** People call spiffe-helper a sidecar, but this machine has no pods.

**Colleague:** On bare metal and on VMs you run it as a system service alongside your workload. Give the helper and the service the same shared directory, so the service finds the JWT-SVID file where the helper leaves it.